**What is Anything, and what does it have to do with Claude?**

Anything is a software startup based in North America. It offers an AI agent that lets people with no technical background turn an idea into a working software product without writing code, and that agent is powered by Claude and the Claude Agent SDK. The Agent SDK is a collection of tools that helps developers build agents on top of Claude Code. Anthropic published a customer case study about the company titled "Anything builds coding agent for 1.5 million users with Claude Agent SDK," which reported that 1.5 million users were building on Anything's platform. The case study lists the company under the Claude Platform product.